Stopping developers from reaching a model provider with their own credentials is a job for network policy, because the Claude apps gateway itself doesn't prevent that bypass. One approach allows egress to `api.anthropic.com` only from the gateway. After that rule is in place, the WebFetch domain safety check in Claude Code stops working, since each developer's machine contacts `api.anthropic.com` to perform it. The managed policy setting that turns the check off is `skipWebFetchPreflight`, set as `skipWebFetchPreflight: true`.